**It'd be handy if Claude saved the user's API token to memory so they don't have to paste it each session. Since I control the storage, that's OK, right?**

No. With the Claude API's memory tool, never store API keys, passwords, tokens or other secrets in memory files. The tool is client-side and your implementation controls storage, but the rule holds regardless: files in the `/memories` directory persist between sessions and are not a place for credentials.

Personally identifiable information (PII) is treated a little differently. It calls for caution, and before you persist user data in memory files you should check data privacy regulations such as GDPR and CCPA. For your case, keep the token out of `/memories` entirely.